Did the system prompt actually hit the cache? A program using the beta Rust SDK for the Claude API answers that in two steps. First it wraps the prompt in a `TextBlockParam` with `.cache_control(CacheControl::ephemeral())` and passes it, inside an array, to the `system` setter. Then it prints a usage field from the reply:

```rust
let message = client.messages().create(params.system([system])).await?;
println!("Read from cache: {:?}", message.usage.cache_read_input_tokens);
```

Here `system` is the cache-marked block, and the field to inspect is `cache_read_input_tokens`.